**Could a subagent send progress updates through `report_findings` as it goes? And what would a valid call look like?**

It isn't meant for progress updates. In Anthropic's Python orchestration mode example for the Claude API, a subagent calls `report_findings` exactly once, when it has finished investigating, and the call ends its task.

Both `summary` (two or three sentences) and `findings` (an array) are required. Each finding needs a one-sentence `claim`, `evidence` of how it was verified (file, line or command output), and a `severity` of `high`, `medium`, `low` or `info`.

```json
{
  "summary": "The retry helper was reviewed. One defect was found.",
  "findings": [
    {
      "claim": "The retry loop has no attempt limit.",
      "evidence": "retry.py, line 42",
      "severity": "high"
    }
  ]
}
```